**Timeline of a user profile ID, from delete call to rejection**

This timeline follows one Claude Platform user profile (the `uprof_` record that represents an end customer) through a delete made with the Python SDK.

**Choosing where to send the request.** If the profile was attached to a workspace that has since been archived, that workspace accepts no more requests. The delete must travel through a workspace that isn't archived.

**The call.** `profile_id` holds the stored `uprof_` ID.

```python
client = anthropic.Anthropic()

deleted = client.user_profiles.delete(profile_id)

print(deleted.id)
```

**A successful response.** The body repeats the ID and carries `"type": "user_profile_deleted"`. From here the delete is permanent.

**A server error instead.** The outcome is unknown, so send the delete again. A `404` on that second attempt means that the first attempt succeeded.

**A `400` instead.** The API refuses the delete while a workspace that has the profile attached remains unarchived. Follow the error message, which can also name a time to wait before the next try.

**After the delete, on the user profile endpoints.** Requests for that ID return `404`.

**The next 10 minutes or so, on inference.** Requests that still carry the deleted ID can keep succeeding for up to about 10 minutes.

**After that window.** Platforms that check the ID on every request begin rejecting those inference requests with a `400`. The instruction to developers is the same on all platforms: stop sending the deleted ID.